The Playground plugin's data-explorer template lists example topics for interactive HTML playgrounds in Claude Code. Three of them are a SQL query builder, an API endpoint designer and a data transformation pipeline. The SQL query builder covers tables, joins, filters, group by, order by and limit. The API endpoint designer covers routes, methods and a request/response field builder. The pipeline follows the stages source → filter → map → aggregate → output.